`client.WithRawResponse.Messages.CreateStreaming(parameters)` returns a raw response for a streaming Claude API request in the Anthropic C# SDK. The `WithRawResponse` prefix gives access to the status code, headers and raw body. When you also need the streamed items as C# objects, call `Enumerate()` on the response, which deserializes it to an `IAsyncEnumerable` that `await foreach` can iterate.

```csharp
using System;
using Anthropic;
using Anthropic.Models.Messages;

AnthropicClient client = new();

MessageCreateParams parameters = new()
{
    MaxTokens = 1024,
    Messages = [new UserMessageParam { Content = "Write a haiku" }],
    Model = Model.ClaudeOpus5_6,
};

var response = await client.WithRawResponse.Messages.CreateStreaming(parameters);
await foreach (var item in response.Enumerate())
{
    Console.WriteLine(item);
}
```